An Owner in Claude Enterprise can add a connector and include it in a group's role, and a person in that group may still be unable to use it. The missing step is the person connecting their own account, thereby authorizing Claude to act as them in the connected application. In the default setup only the member can take that step, which leaves admins with no guarantee that the connector is actually working across the group. This checkpoint is the member gate.